A fallback credit token, returned in `stop_details.fallback_credit_token` on a Claude API refusal (beta), can come from a cache read or from partial output that another model can continue. When partial output is the only basis and no tokens were read from the cache, the token lets the retry continue the response and credits nothing. If the retry is refused too, that second refusal can return a new token.